The `login_client_id` field may appear in only one entry of `auth.issuers`, the list of OpenID Connect issuers on a self-hosted Claude Managed Agents server. It has no default and holds the client ID of the application that terminal login uses. Its companion, `login_scopes`, sets the scopes that the login requests and defaults to `[openid]`. That field needs `login_client_id` to be set.

```yaml
login_client_id: terminal-login-app
login_scopes: [openid, profile]
```